Text, thinking blocks and tool use can all appear in a streamed Claude API response, so a program has to treat each one appropriately. In the Python SDK, it does so by looping over the `client.messages.stream()` object itself and dispatching on `event.type`, with values such as `content_block_start` (a block begins) and `content_block_delta` (more content arrives).

```python
with client.messages.stream(
    model="claude-opus-5-6",
    max_tokens=64000,
    messages=[{"role": "user", "content": "Analyze this problem"}]
) as stream:
    for event in stream:
        if event.type == "content_block_start":
            print("\nnew block:", event.content_block.type)
        elif event.type == "content_block_delta":
            print(event.delta.type)
```